**I assumed that everything Claude Desktop carries over to a new organization stays inactive until the user approves it. Is that right?**

No. In third-party deployments, Claude Desktop v2.31226.0 (2026-10-08) changed what `claudeAiImport.automatic3pImport`, the setting that brings a computer's content to its new organization, did without asking. Cowork memory and global instructions that it brought over were used at once. Scheduled tasks, plugins and skills arrived on or off as they had been, so a task that was on arrived on.

Only a brought-over project's instructions waited for the user to accept them before new tasks used them.

The change could also reach computers that had moved organizations under an earlier release, at their first launch on this version.